**New here. I found `option.WithResponseInto` in Anthropic's Go SDK but don't understand what to hand it or where it goes.**

Give it the address of an `*http.Response` variable, and place it after the params in `client.Messages.New()`. The option exposes the raw HTTP response from the Claude API, which is how you examine the status code and headers.

```go
var response *http.Response
message, err := client.Messages.New(
	context.TODO(),
	anthropic.MessageNewParams{
		MaxTokens: 1024,
		Messages: []anthropic.MessageParam{
			anthropic.NewUserMessage(anthropic.NewTextBlock("Name three rivers.")),
		},
		Model: anthropic.ModelClaudeOpus5_6,
	},
	option.WithResponseInto(&response),
)
if err != nil {
	panic(err)
}
fmt.Printf("%+v\n", message.Content)
fmt.Printf("Status Code: %d\n", response.StatusCode)
fmt.Printf("Headers: %+#v\n", response.Header)
```

Deal with `err` first. After that, `response.StatusCode` and `response.Header` are readable next to the parsed `message.Content`.